**Q: Zoom Video SDK, Windows, C++. Callbacks never fire. Why?**

Most likely your app has no Windows message loop. The Zoom plugin's video-sdk/windows skill attributes 99% of "callbacks not firing" issues in the Zoom Video SDK for Windows to that omission, and it labels this the most common issue. By the skill's account, the SDK relies on the Windows message pump to deliver callbacks, so without a loop they get queued and never run. Check for the loop before suspecting anything else. The skill covers the fix in `troubleshooting/windows-message-loop.md`, and it points to `troubleshooting/common-issues.md` for error code tables if the runtime problem turns out to be something different.